**For cloud recording, camera control and remote control in the Zoom Video SDK on Windows, which delegate callbacks give me a handler object?**

Three callbacks on `IZoomVideoSDKDelegate` do, per the Zoom plugin's Windows delegate reference. `onCloudRecordingStatus` passes an `IZoomVideoSDKRecordingConsentHandler*`, `onCameraControlRequestReceived` passes an `IZoomVideoSDKCameraControlRequestHandler*`, and `onRemoteControlRequestReceived` passes an `IZoomVideoSDKRemoteControlRequestHandler*`. Alongside them are status callbacks: `onUserRecordingConsent` when a user gives recording consent, `onCameraControlRequestResult` with an approval flag, `onRemoteControlStatus` when remote control status changes, and `onRemoteControlServiceInstallResult` for the service install result.

```cpp
void onCloudRecordingStatus(RecordingStatus status,
                            IZoomVideoSDKRecordingConsentHandler* handler) override {}
void onCameraControlRequestResult(IZoomVideoSDKUser* user, bool isApproved) override {}
```